The deprecated registry (`deprecated.mdx`), the page listing every Deprecated feature of the Model Context Protocol (MCP) specification, carries no normative force of its own. SEP-2596 (created 2026-04-17, Final) describes it as a derived view. It is kept consistent with two other kinds of record, the deprecation notices attached to each feature and the changelog entries, and those are the normative records of a deprecation. The registry's role is to collect the information on a single page.